A federation rule in Workload Identity Federation (WIF) matches a Google Cloud workload's identity token and maps it to an Anthropic service account for Claude API access. Add a separate rule for each environment, such as production and staging, so that one can be revoked without affecting the others. The rules can share one federation issuer, `https://accounts.google.com`, because Google Cloud workloads are differentiated with rules rather than issuers.